Boris Cherny, Creator of Claude Code at Anthropic, said in the Office Hours interview with Spotify that the biggest thing for him was not having to edit code anymore. In his earlier workflow the model wrote maybe 70% or 80% of the code, depending on the model. He always had to go into an IDE (integrated development environment) for the last-mile edits, and then he stopped having to do so.